A monitoring vendor is retiring an old alert type from its MCP server, and Ifeoma owns the release. Customers' agents still hold open streams and registered callback URLs for that alert, and she does not want them waiting for messages that will never come.

Under the MCP Events extension (SEP-3415, Final, created 2026-10-05), those subscriptions no longer hold a valid contract, and the server SHOULD end them with each delivery mode's termination signal. Push streams, the long-lived `events/stream` requests, get `notifications/events/terminated`. Webhook subscriptions, created with `events/subscribe`, get a `terminated` envelope. The same applies when a server changes a type's `inputSchema` or `payloadSchema` incompatibly in place, although a breaking change SHOULD instead be published under a new event name.

Her release also adds an optional field to a different alert's payload. That change is purely additive, and purely additive changes MUST NOT terminate subscriptions.